Asking a customer a question and making a decision are different actions, and a request for quote can need either. If a value was never given, someone has to ask for it. If a value was given twice with conflicting content, someone has to decide. A single combined list of problems would hide which action applies, so the intake form in the claude-for-manufacturing plugin files never-stated fields in `missing_register` and contradictory ones in `ambiguous_register`.